To load a skill that sits in a `.claude/skills` folder beneath the starting folder while the Bash sandbox is on, a Claude Code user has two options: launch Claude Code in that subfolder, or use `/cd` to go there. Otherwise the skill does not load. This rule came with the change to nested skill loading in Claude Code 2.1.319.